**Q: The alts platform's total doesn't line up with the custodian's totals. I assume the `/pre-meeting` skill treats that as a data conflict and drops the alts number?**

No, it does neither. The `/pre-meeting` skill in Anthropic's Claude for Financial Advisors plugin tells Claude that a gap between an alternative investment platform's total and the custodian's totals is not a conflict. Its reason is that the two systems hold different assets, so their totals have no cause to agree. The instruction that follows is direct: "Never leave the alts total out because of it." The platform's own total stays on the prep doc's held-away alts line, the single line that summarizes alternative investments held on that platform.